A logistics team has deployed its parcel-routing assistant to Azure Kubernetes Service (AKS) and wants proof that the pods can reach Claude without a stored key. They have already configured Workload Identity Federation (WIF), in which a workload trades a token issued by Microsoft Entra ID for a short-lived Anthropic access token.

With Entra Workload Identity on AKS, the check is to run the token exchange from inside a labeled pod. The pod first sends its Kubernetes-projected token to Entra, then presents the resulting Entra access token at `POST /v1/oauth/token`.

A working setup answers with status `200`. The response contains an `access_token` that starts with `sk-ant-oat01-` and an `expires_in` value, which is counted in seconds. The pod calls the Claude API with that access token.